`/claude-api` works in Claude Code without an install step, because the `claude-api` skill comes bundled. The skill gives Claude reference material for the Claude API and its SDKs. Typing the command invokes it directly:

```text
/claude-api
```

It also activates automatically in two situations: your project already imports an Anthropic SDK, or you ask Claude to help build something with the Claude API.